**Q: I'm about to send Claude Code telemetry to our shared collector. When Claude Code hits an unexpected crash inside itself, do we get the full stack trace in the logs?**

No. When Claude Code catches an unexpected internal error, it logs an OpenTelemetry event named `claude_code.internal_error`, and that event deliberately carries very little about the error. You get `error_name`, the error's class, for example `"TypeError"` or `"SyntaxError"`. You also get `error_code`, a Node.js errno code like `"ENOENT"`, but only if the error object has one. Neither the error message nor the stack trace is ever part of the event. So you can count internal errors and group them by class or errno code, but you can't read their text from your backend.